**Comparing the tool groups in item for Claude**

The Claude marketplace listing for item, which works with customer relationship management (CRM) data, names 22 tools. Sorted by the thing named in each tool, they form five groups plus one tool that stands alone, and the groups differ in which verbs they include.

**Objects (seven tools).** This is the largest group: `search_objects`, `get_object`, `list_object_types`, `get_object_schema`, `create_object`, `update_object`, and `delete_object`. It is the only group with tools named for types and schemas.

**Lists (five tools).** item offers `list_lists`, `get_list`, `create_list`, `add_to_list`, and `remove_from_list`. The add and remove pair appears in no other group.

**Tasks (four tools).** The names are `search_tasks`, `create_task`, `update_task`, and `delete_task`. The same four verbs of search, create, update, and delete also appear among the object tools.

**Notes (three tools).** These are `create_note`, `edit_note`, and `search_notes`. Notes use the verb "edit" where objects and tasks use "update."

**Saved views (two tools).** The smallest group holds `list_views` and `execute_view`, and it is the only place where the verb "execute" occurs.

**Standalone.** One more tool, `ask_item_assistant`, belongs to none of these groups.

Across the groups, a tool beginning with "create" is listed for objects, lists, notes, and tasks. A tool beginning with "delete" is listed for objects and tasks only, and the tools beginning with "search" cover objects, notes, and tasks.